**Q: I keep hearing that "agent skills" can help you build an MCP server. What are they, and what do they actually do for that job?**

Agent skills are portable instruction sets that give an AI coding assistant domain knowledge for a task. For Model Context Protocol (MCP) development, the knowledge they carry is the set of design decisions behind a server: which deployment model to use, which tool patterns to follow, and how to handle auth. With those decisions encoded, your coding agent can question you about your use case and then scaffold an MCP server that fits your answers. A reference set of such skills is available as the `mcp-server-dev` plugin.